Fast mode, the premium-priced Claude option for up to 2.5x higher output tokens per second, combines with some pricing features and not others. It is not available with the Batch API, the asynchronous service with a 50 percent discount. Prompt caching multipliers for cache writes and reads do apply on top of fast mode prices. So does the 1.1x data residency multiplier charged for US-only inference on Claude 4.6 and later models.